**We already have Meeting SDK credentials and a working signature. I assume the Zoom Video SDK UI Toolkit can join sessions with those too?**

No, and that mix-up is a known reason for failed joins. The UI Toolkit troubleshooting page in the Zoom plugin for Claude (a partner-built plugin in anthropics/knowledge-work-plugins) lists four common causes of a session that doesn't join:

1. The `videoSDKJWT` is missing or invalid.
2. The JWT has expired.
3. The app uses Meeting SDK credentials or a Meeting SDK signature instead of Video SDK credentials and a JWT.
4. The session name or passcode doesn't match.

Your plan is the third item. Switch to Video SDK credentials and a Video SDK JWT, and if the join still fails, work through the other three.